Opening a file only at the moment it becomes necessary, instead of reading everything at launch, is an explicit instruction to Claude in one of Anthropic's healthcare skills. The rule covers the subskill files, which hold the steps for each stage of a prior authorization review: `references/01-intake-assessment.md` and `references/02-decision-notification.md`. It comes from the SKILL.md of `prior-auth-review-skill` in the GitHub repository anthropics/healthcare, which says not to pre-read the whole skill on bootup.